`ANTHROPIC_SERVICE_ACCOUNT_ID` does not have to be set separately for `setup init`, the command that initializes an MCP tunnel on Claude Platform (research preview). The command authenticates through Workload Identity Federation and reads the federation rule ID from `ANTHROPIC_FEDERATION_RULE_ID`. The setup component derives the service account from that federation rule.